The dark palette of the Claude for Manufacturing artifact style is declared twice in `shared/artifact-style.md`. One copy sits inside `@media (prefers-color-scheme: dark)` under the selector `:root:not([data-theme="light"])`, and the other sits under `:root[data-theme="dark"]`. Both redefine the same CSS custom properties with the same values. Abridged to three tokens, the two blocks are:

```css
@media (prefers-color-scheme: dark) {
  :root:not([data-theme="light"]) {
    --ink: #E8EAEC;
    --paper: #15181B;
    --accent: #6BA8D4;
  }
}

:root[data-theme="dark"] {
  --ink: #E8EAEC;
  --paper: #15181B;
  --accent: #6BA8D4;
}
```